**Checking trimming options before a long agent run**

Bongani runs a coding agent whose sessions grow very long. Before he moves it to a different Claude model, he wants to know which built-in ways of managing that history the model offers.

The Claude Models API (`GET /v1/models`) answers through `capabilities.context_management`. A `supported` boolean reports overall context management support, and three entries report individual strategies: `clear_thinking_20251015`, `clear_tool_uses_20250919` and `compact_20260112`. Each strategy entry holds its own `supported` boolean or is null. A model supporting all three returns:

```json
"context_management": {
  "clear_thinking_20251015": { "supported": true },
  "clear_tool_uses_20250919": { "supported": true },
  "compact_20260112": { "supported": true },
  "supported": true
}
```

Since his agent depends on `compact_20260112`, Bongani reads that entry rather than stopping at the overall flag. His check tests for null before reading `supported`.